**Q: I administer our company's RingCentral system. Am I right that the RingCentral Phone plugin for Claude will let me provision new users and manage settings for the whole team?**

No, that is outside what it is built for. The Claude marketplace listing for RingCentral Phone says it is "focused on personal communication workflows, not account administration, provisioning, or team-wide system management." Its intended audience is individual users who want a faster way to stay on top of day-to-day communications. In practice that means a person working with their own RingCentral activity in Claude: missed calls, SMS conversations, voicemails, call recordings and contacts. You could use it for your personal communications, but the listing places provisioning and team-wide management outside its focus.